Graduates of a Dakar university log in to an alumni portal whose help assistant is supposed to speak French only. Some write in English, and the developer has been appending "(en français)" to each message by hand-written string code.

The Messages API's `system` parameter holds the system prompt, the most reliable place for a response-language instruction. With the Python SDK and Claude Opus 5.6:

```python
import anthropic

client = anthropic.Anthropic()

message = client.messages.create(
    model="claude-opus-5-6",
    max_tokens=1024,
    system="Always respond in French, regardless of the language the user writes in.",
    messages=[{"role": "user", "content": "How do I reset my password?"}],
)

print(message.content)
```

Here the question is in English and the system prompt asks for a French answer; `print(message.content)` displays what came back. The graduate's message stays untouched, and the language instruction remains stable over every turn of the conversation.